A Zoom meeting UUID that starts with `/`, such as `/xyzAbC123==`, should be double-encoded before it goes into a REST API path. In JavaScript that takes two nested calls:

```javascript
const encoded = encodeURIComponent(encodeURIComponent(uuid));
```

Checking the UUID's encoding and applying this double-encoding is what the common-fixes table of the partner-built Zoom plugin, in anthropics/knowledge-work-plugins, prescribes for a "404 Meeting not found" error.